**So I drop my Python scripts in a folder and the Claude Agent SDK agent works out the rest, right?**

Placing them is only half of the setup. For running scripts through the Bash tool, the Claude Cookbook tutorial "The chief of staff agent" (September 12, 2025) says to put them somewhere the agent can reach, such as `chief_of_staff_agent/scripts`, and also to add context on what each script is and how it can be called.

Where that description goes depends on who uses the script. For scripts meant for the main agent, write it in CLAUDE.md, the agent's persistent instructions file. For scripts meant for a subagent, a specialized agent the main one coordinates, write it in that subagent's own MD file. In the tutorial, `talent_scorer.py` is a core tool for the recruiter subagent.